**Dialogue: a finance lead and an engineer read one Claude Opus 5.5 results table**

The table comes from Anthropic's internal benchmark of 134 repository coding tasks on Claude Managed Agents. Subagents are Claude Haiku 5.5 at `medium` effort under a Claude Opus 5.5 orchestrator.

| Claude Opus 5.5 setup | Passed | Per attempt | Per passed attempt |
| --- | --- | --- | --- |
| Alone, `medium` | 72.1% | $4.78 USD | $6.63 USD |
| `medium`, subagents | 68.8% | $3.35 USD | $4.86 USD |
| `medium`, subagents, 113-word delegation system prompt | 67.9% | $3.27 USD | $4.81 USD |
| Alone, `low` | 63.0% | $1.84 USD | $2.92 USD |

**Finance:** The bottom row wins. A pass costs $2.92 there, and nothing else is under $4.81.

**Engineer:** It has the lowest price per pass and also the lowest pass rate: 63.0%, where `medium` alone reaches 72.1%.

**Finance:** Do subagents give us the saving without that loss?

**Engineer:** They shrink both. Measured against `medium` alone, subagents cut cost by 30% without the prompt and 32% with it, and gave up 3.3 and 4.2 percentage points. Lowering effort to `low` cut 62%, roughly double, and gave up 9.1 points.

**Finance:** How solid is the 9.1?

**Engineer:** Its 95% interval runs from 5.0 to 13.3. All these differences are paired by task inside each run, with bootstrap intervals over the 134 tasks. Anthropic added the `low` comparison after the runs were done.

**Finance:** So every cheaper row passes less often.

**Engineer:** On this benchmark, yes. We have to decide how many points of pass rate we can give up before we pick a row.